**Q: I thought computer use in Claude Desktop could press Win+Tab on Windows without any extra permission. Isn't that right?**

That's out of date. Claude Desktop v5.1231.0 (2026-11-10) changed computer use on Windows so that it needs the "Use system shortcuts" permission before it presses the Windows key together with Tab, a number key or a symbol key. Win+Tab falls under that rule, and so does a combination such as Win+1. If you want computer use to press any of those key combinations on your Windows PC, it has to have the "Use system shortcuts" permission first.